**Why default threshold compaction returns 400 with `thread`**

Left at its defaults, compaction at a token threshold is rejected with a 400 error on a request that uses message threads, the beta server-side conversation feature of the Claude Messages API. The reason is that `pause_after_compaction` starts out `false`. Supplying `instructions` is also refused. Exactly one configuration works, and it does so on the Claude API, Claude Platform on AWS, and Claude in Microsoft Foundry: no `instructions`, `pause_after_compaction` set to `true`, on the `compact_20260112` edit.